Handling for unusual cases is recorded in a two-column table, Scenario and What to Do, under the heading Exceptions and Edge Cases. Measurement is recorded in a three-column table, Metric, Target and How to Measure, under the heading Metrics. Both tables are part of the standard operating procedure (SOP) template in the `/process-doc` skill, which Anthropic publishes in the Operations plugin of the anthropics/knowledge-work-plugins repository.